HIPAA readiness and zero data retention (ZDR) each stop the capture of Claude in Chrome's local sessions, the conversations that run on the user's machine in the classic side panel or from a scheduled shortcut. The first applies while it is enabled for the organization, and the second while it is in effect for those sessions. During that time, a Claude Enterprise organization's Compliance API local session endpoints have no capture of such conversations to return.